An engineering manager heard a colleague mention Anthropic's Development Partner Program and wanted to see where the Privacy Policy refers to it. She was reading a copy of the policy that she had saved in March 2025, and a search for the name found nothing.

Her copy was too old. Anthropic added the reference to the Development Partner Program in the Privacy Policy update effective May 1, 2025, and placed it in Section 10 (Legal Bases of Processing). That addition was the only change that Anthropic listed for the May 1, 2025 update in the Anthropic Privacy Center article "Updates to our Privacy Policy". To read the reference, she needs Section 10 of the version that took effect on May 1, 2025, not her earlier saved copy.